# Troubleshooting: silent problems in a Claude Managed Agents multiagent run

These entries cover the Managed Agents beta (`managed-agents-2026-04-01`) with the Anthropic Python SDK. The features need `anthropic>=0.118.0`.

**`agent.model.effort` is None after `client.beta.agents.create`.** The response echoes the resolved model configuration, so even an agent created without `effort` should show the model's default. None means the organization's beta header lacks the feature. No error was raised because the field is dropped, not rejected.

**The session stays `idle` after `sessions.create` with `initial_events`.** Poll `sessions.retrieve` while the status is `idle`. If it doesn't move, call `sessions.events.list`. An empty result shows that the gateway discarded `initial_events` because your beta header doesn't carry it yet. If the seeded message is in the log, keep waiting.

**The coordinator's text streams, but a subagent's doesn't.** Previews, the partial text sent while the model generates, are scoped to a thread. The session-level stream previews only the primary thread. A child's previews are on its own stream, `GET /v1/sessions/{session_id}/threads/{thread_id}/stream`:

```python
with client.beta.sessions.threads.events.stream(
    thread_id,
    session_id=session.id,
    event_deltas=["agent.message"],
    betas=["managed-agents-2026-04-01"],
) as thread_stream:
    for ev in thread_stream:
        if ev.type == "event_delta":
            print(ev.delta.content.text, end="", flush=True)
        elif ev.type in ("session.thread_status_idle",
                         "session.thread_status_terminated"):
            break
```

`session.thread_status_idle` signals that the child's turn is done; `session.thread_status_terminated` also ends the loop.

**The child stream is open, yet a response produced no deltas.** One cause is a late connection. A stream opened after a model request began gets no deltas for that request, and reconnecting doesn't resend what was missed. Open the child stream the moment `session.thread_created` appears on the session-level stream, which catches the child from its first response.